A wrapper script at a furniture maker starts the assembly-instructions agent with a long string of flags naming each container definition and a project label. The upgrade commands will be typed by hand, outside that wrapper.

For a Docker Compose upgrade of self-hosted Claude Managed Agents, two environment variables carry this information in the terminal used for Compose commands. When the stack uses extra Compose files, `COMPOSE_FILE` must list every file. That includes the base `docker-compose.yml` and any `docker-compose.override.yml`, not only the extras. For a stack with an added egress file:

```bash
export COMPOSE_FILE=docker-compose.yml:docker-compose.egress.yml
```

When the stack has a custom project name, that name is exported as `COMPOSE_PROJECT_NAME`. Each variable is conditional: the first applies to stacks with extra files, the second to stacks with their own project name.